**New here. Where exactly does `cache_control` go in a Claude Messages API request?**

It can go in either of two places, and you need it in one of them because prompt caching on the Messages API is opt-in. At the top level of the request, it enables automatic caching, which applies the cache breakpoint to the last cacheable block and moves it forward as a conversation grows. On individual content blocks, it sets explicit breakpoints (up to 4) for fine-grained control over what is cached. This Python example uses the top-level form:

```python
client = anthropic.Anthropic()

response = client.messages.create(
    model="claude-opus-5-6",
    max_tokens=1024,
    cache_control={"type": "ephemeral"},
    system="You are an AI assistant tasked with analyzing literary works.",
    messages=[
        {
            "role": "user",
            "content": "Analyze the major themes in 'Pride and Prejudice'.",
        }
    ],
)
```